`TOOL_SEARCH_DEFINITION` in the Python Claude Cookbook recipe "Tool search with embeddings" (November 24, 2025) defines `tool_search` as an ordinary custom tool. Its `input_schema` requires a string `query` and accepts an optional number `top_k`, with a default of 5.

```python
TOOL_SEARCH_DEFINITION = {
    "name": "tool_search",
    "description": "Search for available tools that can help with a task. Returns tool definitions for matching tools. Use this when you need a tool but don't have it available yet.",
    "input_schema": {
        "type": "object",
        "properties": {
            "query": {
                "type": "string",
                "description": "Natural language description of what kind of tool you need (e.g., 'weather information', 'currency conversion', 'stock prices')",
            },
            "top_k": {
                "type": "number",
                "description": "Number of tools to return (default: 5)",
            },
        },
        "required": ["query"],
    },
}
```